The audit-big-cartel-cart-and-checkout skill is one of the skills in the BigCartel Sales & CRO Skills - Automations.app plugin on the Claude marketplace. It diagnoses drop-off in a Big Cartel shop's cart or checkout. Two kinds of input feed the diagnosis: public storefront signals and funnel data supplied by the merchant. The skill's aim is to reduce shipping, variant and payment surprises.